**My Console Admin key gets a 401 from the Claude Academy enrollments endpoint. It's an admin key, so why is it rejected?**

`GET /v1/organizations/academy/enrollments` accepts only an Enterprise Admin API key. A Console Admin API key doesn't work there, and neither does a Developer API key. You'll also see 401 with the right kind of key if it was disabled or deleted, or if only part of it was sent. Send the entire value of an active Enterprise Admin API key.

That key must also have the `read:academy` scope. Without it, the response is a 403 with this message, where each placeholder lists scopes:

```
Missing required scopes. Got: {scopes} Needed: {scopes}
```

The remedy for the 403 is to create a key that has `read:academy`.